**My plan was one HTTP call: send the question, Claude runs my `get_weather` function, I get the final answer. Why doesn't that happen?**

With custom tools in the Claude Messages API, on any model, the exchange covers more than one request. The first request defines the tool in `tools`. If Claude calls it, the response holds a `tool_use` block that names the tool and supplies the input:

```json
{
  "type": "tool_use",
  "id": "toolu_01A09q90qw90lq917835lq9",
  "name": "get_weather",
  "input": { "location": "San Francisco, CA" }
}
```

Your code then runs the function and makes a further request that carries the output as a `tool_result` block. If you would prefer not to write that loop by hand, the SDK's tool runner can handle the agentic loop automatically.